Yuki has finished the AWS side of deploying Claude Desktop on 3P with Amazon Bedrock and is handing off to the colleague who builds the device configuration. He asks what he needs from her.

She records four values from the IAM Identity Center **Settings** page:

- **AWS access portal URL**, in the form `https://d-xxxxxxxxxx.awsapps.com/start` or a custom subdomain
- **Identity Center region**, the region where Identity Center is enabled
- **AWS account ID**, the 12-digit ID of the account that the permission set was assigned to
- **Permission set name**, the name she gave the permission set

Yuki flags the second value in her note, because the Identity Center region may differ from the Amazon Bedrock region and her colleague should not assume the two match.